**Script review: building the images for self-hosted Claude Managed Agents on Kubernetes**

This shell script was proposed for building the three container images that the Helm charts deploy:

```bash
cd kubernetes
REGISTRY=us-docker.pkg.dev/my-project/cma
TAG=latest
PLATFORM=linux/amd64
for part in server dispatcher sandbox; do
  docker buildx build --platform "$PLATFORM" -f kubernetes/$part/Dockerfile -t "$REGISTRY/cma-$part:$TAG" --push .
done
```

**Working directory.** Remove the `cd`. Every install command runs from the top directory of the extracted release archive. That archive comes through your Anthropic account team, or through the Claude Console after you sign in and switch to an organization that already has access.

**Tag.** Replace `latest` with the release version. It appears in the archive's name after the `v`, and both charts look for images tagged with it.

**Image names.** The loop would produce `cma-server`, but the server image is named `cma-server-image`. The other two names, `cma-dispatcher` and `cma-sandbox`, come out correctly.

**Sandbox build.** Only the server and dispatcher builds pass `-f` and use `.` as the context. The sandbox build has no `-f`, and its context is `kubernetes/sandbox`.

**Variables to confirm.** `PLATFORM` must be the architecture of the cluster's nodes. `REGISTRY` must be one that the cluster can pull from, and the same value goes in `image.registry` in the chart values.

Corrected version, for release `1.2.3`:

```bash
REGISTRY=us-docker.pkg.dev/my-project/cma
TAG=1.2.3
PLATFORM=linux/amd64
docker buildx build --platform "$PLATFORM" -f kubernetes/server/Dockerfile -t "$REGISTRY/cma-server-image:$TAG" --push .
docker buildx build --platform "$PLATFORM" -f kubernetes/dispatcher/Dockerfile -t "$REGISTRY/cma-dispatcher:$TAG" --push .
docker buildx build --platform "$PLATFORM" -t "$REGISTRY/cma-sandbox:$TAG" --push kubernetes/sandbox
```